Pasting the product brochure seemed the quickest way to summarize a set of warranty-claim instructions for Claude, so a developer at a home appliance repair service did that. The blurb runs to roughly 1,400 characters and still wraps one phrase in `<note>` tags.

These instructions are an Agent Skill, and the summary is the `description` field in the YAML frontmatter at the top of its `SKILL.md` file. Three validation rules apply to that field: it cannot be empty, it holds at most 1,024 characters, and it must not contain XML tags. The brochure text breaks the second and third, and deleting it entirely would break the first.

```yaml
description: Drafts warranty claims for appliance repairs. Use when a technician supplies a serial number and fault report.
```

Every Skill's name and description are loaded into the system prompt at startup, whereas the longer details can sit in the body.